**Why Claude Code asks before writing `.npmrc` or `.bazelrc`**

Some build-tool configuration grants code execution, which is why a write to `.npmrc`, `.bazelrc`, `bunfig.toml`, `.yarnrc*`, `.pre-commit-config.yaml`, `.devcontainer/` or similar files triggers a prompt in Claude Code. Release 2.1.160, dated June 2, 2026, introduced this check for sessions running in `acceptEdits` mode.